`aws bedrock get-trusted-access-program` is the AWS CLI command that shows whether an application to become an Enterprise Frontier Safeguards (EFS) platform on Amazon Bedrock has been approved. Anthropic reviews the application, and the applicant is approved when the command returns the status `eligible`.

```bash
aws bedrock get-trusted-access-program \
  --program-identifier anthropic-efs-platform \
  --region us-east-1
```